**48 rows or 12: size limits for Claude Code mod drawing by surface**

Twelve plain rows remained the allowance in the terminal, while VS Code, the desktop app and the mobile apps moved to as many as 48 rows with Markdown permitted. A mod author targeting several surfaces therefore faces two different limits. They date from Claude Code 2.1.301 (October 15, 2026) and apply to a tree drawn above the question dialog.